**Traffic goes to AWS despite a valid Anthropic key**

Kenji, a platform engineer, sets `ANTHROPIC_API_KEY` for an experiment, yet Claude Code keeps sending requests through Amazon Bedrock. He finds `CLAUDE_CODE_USE_BEDROCK` still set in his shell.

That variable explains it. When several credentials are present, Claude Code follows a precedence order, and cloud provider credentials come first. They apply whenever `CLAUDE_CODE_USE_BEDROCK`, `CLAUDE_CODE_USE_VERTEX`, or `CLAUDE_CODE_USE_FOUNDRY` is set, ahead of API keys, tokens and subscription logins. To let the key take effect, he removes the variable before starting Claude Code:

```bash
unset CLAUDE_CODE_USE_BEDROCK
```

There is an exception to first place. While a user is signed in to a Claude apps gateway, a self-hosted gateway that an organization runs with corporate SSO sign-in, model requests use the gateway token instead of any credential in the precedence list. This holds even when one of those three variables is set.